The end of a consultation is also the end of the advisor thread that handled it in Claude Managed Agents (beta). Threads can likewise terminate by hitting an unrecoverable error or by being archived, and for a workflow run's threads the server does the archiving on its own. A terminated thread takes no more input, a state reported by `session.thread_status_terminated`.